Consider an agent on the Claude API that reads a profile, then looks up orders, then checks inventory. If each result enters Claude's context and Claude reasons over it before making the next call, the sequence costs three round trips. Latency and token use grow with every one, even though most of that in-between data has no later use. This pattern of one round trip per call is how standard tool use works.